**Q: What's the command to start Claude Code in its own git worktree? Also, is it CLI-only or does the Desktop app do it too?**

Both work. In the Claude Code CLI, the `--worktree` flag starts a session in an isolated git worktree, and you can pass a name after it. Adding `--tmux` launches the session in its own Tmux session.

```
claude --worktree
claude --worktree my_worktree
claude --worktree my_worktree --tmux
```

The first line starts an isolated session, the second names the worktree `my_worktree`, and the third also opens it in Tmux. In the Desktop app, open the Code tab and check the worktree checkbox.